Manual thinking, in which Claude reasons against a token budget, is switched on automatically by Managed Agents for Claude 4.5 models. The budget is fixed by Managed Agents, and the developer can't raise or lower it. This differs from extended thinking on the Messages API, where each request names its own `budget_tokens` value. The automatic fixed budget applies to the Claude 4.5 generation only; newer models in Managed Agents get adaptive thinking. Effort on the agent's model is the setting that Managed Agents offers in place of a budget.